Fatima administers the servers at a regional newspaper. A developer has asked to deploy a service that calls Claude to draft headlines, and the target machine still runs Node.js 18. She needs to know which version to provision.

The service uses the Anthropic SDK for TypeScript (`@anthropic-ai/sdk`), the library for reaching the Claude API from server-side TypeScript or JavaScript. Its Node.js support has two conditions. The version must be Node.js 20 LTS or later, and it must be non-EOL, meaning that it has not reached end of life.

Node.js 18 fails the first condition, so the machine needs an upgrade. The second condition shapes her choice: a version number of 20 or higher is not enough if that release line has already reached end of life. Fatima checks the dates at endoflife.date/nodejs and installs a version that passes both tests.